**How to Take an Idea to Reviewed Code with Matt Pocock's Skills**

Matt Pocock's Skills is a Claude marketplace plugin whose agent skills are used through slash commands. The skills are composable, and the steps below show one way to combine several of them for a single feature.

**Step 1: Configure the repository.** Run `/setup-matt-pocock-skills`. This is done once per repo, and it configures issue tracking and documentation paths.

**Step 2: Test the idea.** Run `/grill-me` to stress-test the decision. The plugin calls this practice grilling, and its purpose is to challenge your thinking before code is written.

**Step 3: Write it down.** Run `/to-spec` to turn the conversation into a formal spec.

**Step 4: Divide the work.** Run `/to-tickets` to break the plan into trackable tickets.

**Step 5: Build.** Run `/implement`, which builds from specs using test-driven development (TDD). The plugin also provides `/tdd` as its own skill for test-driven development.

**Step 6: Review.** Run `/code-review`. The review is dual-axis: one axis checks the code against standards, and the other checks compliance with the spec.

The commands in the order used here:

```
/setup-matt-pocock-skills
/grill-me
/to-spec
/to-tickets
/implement
/code-review
```

For later features in the same repository, the first command does not need repeating, so the sequence can begin at `/grill-me`.